**Q: We're a platform that offers Anthropic's Enterprise Frontier Safeguards (EFS) to our customers, and one of them is leaving the program. I assumed ending EFS just means deleting their user profile. Is that all there is?**

No. Ending EFS for a customer covers actions such as moving the customer's traffic off EFS, removing their eligibility mark, or deleting their user profile. Deletion is one of these.

Some effects are visible afterward. Once you remove the mark, reading `programs.efs` on the customer's user profile returns `null`, which is expected. After a deletion, if you handle a `user_profile.program_status_updated` webhook event (Claude Platform only) and retrieve the profile it names, a 404 error means that profile was deleted.

Moving traffic is also the required response when `programs.efs.status` reads `rejected` for a customer served with EFS.